**I've been typing `/claude fix this test` in merge request comments like a slash command. Why does Claude Code ignore me in GitLab?**

The slash is the mistake. Claude Code for GitLab CI/CD (currently in beta) reacts to a mention, so the comment has to contain `@claude`. Writing `/claude` does not get a response. Your comment should read like this:

```
@claude fix this test
```

Correct spelling is only half of it, because the mention trigger also has to be configured for your project. That trigger is what lets GitLab notice `@claude` in an issue, merge request or review thread and run the Claude Code job. Without it, even a properly written mention goes unanswered.